**Can we block employees from spinning up their own Claude accounts with a company email?**

Yes. With centralized management, in beta on Enterprise plans, a parent owner or admin can turn on **Restrict organization creation** in the parent organization console at admin.claude.com. It stops anyone on your verified domains from creating a new organization, and that includes a personal account.

The toggle is on the Organizations page, in the section called Security. The console's side menu also has a page named Security, which is a separate place: that page lists the HIPAA status of each organization. For the creation block, go to Organizations.